For the third time this week, PowerPoint has frozen while Sofia, a sales manager, was working with Claude for M365. She has been emailing IT vague notes like "it hung again," which gives them little to go on.

When something goes wrong, or when Office often stops responding, she can hand IT a real record. In the Claude pane, she selects More options, then Download Transcript. The downloaded file contains her chat and shows what Claude was doing when the problem started. She sends that file, along with the time the problem happened, to her IT admin through her usual support channel. The time matters because it is the key her admin uses to find matching entries in every other record.